Labeling a Claude Enterprise cost report with readable project names is a join between two responses, and the code doing it should allow for projects that end up unnamed. One side is the Usage and Cost Analytics API report grouped by project (beta, for organizations with access to project tags). The other is the output of Get Project Usage or Get Chat Project Usage, either of which can leave a name out. Find the entry whose `project_id` equals the report row's `claude_project_id`, then take its `project_name`.